The CloudFormation template for Enterprise Frontier Safeguards (beta) customer-owned storage creates the Amazon S3 bucket, its KMS key, and the IAM roles in one stack. Deploy it by running the command from the Claude Console's **Connect storage** dialog as shown, since your values are already filled in. The template refuses any stack name except this one, where `RoleDigest` is a 20-character value that's already in the command:

```text
anthropic-storage-<RoleDigest>
```

A deploy that worked prints `Successfully created/updated stack` and the stack's name.